A high school teacher had held off using Claude to make handouts and lesson slides because the tools still carried a beta label, and she wondered whether her free account would keep access to them. Anthropic removed the label on October 8, 2026. Claude Docs, Claude Slides, and Claude Design left beta that day and became available on every Claude plan, including Free. Anthropic gave a figure for how much the tools had been used: it said people had made more than 45 million docs, decks, and designs in Claude since the company introduced Docs, Slides, and Design in every Claude conversation. It added that most of what it had shipped since then came from user feedback and made the tools easier to use every day, which it gave as the reason for ending the beta.